Both push-based and pull-based integration of Claude ticket routing have a drawback, and the drawbacks differ. Push-based integration, in which the support ticket system sends webhook events to your routing service, needs you to expose a public endpoint. Pull-based integration, in which your code retrieves the latest tickets on a schedule, depends on its pull frequency. It might make unnecessary calls to the ticket system when the frequency is too high, or be overly slow when the frequency is too low.